**Annotated listing: what a Streamlit prototype of a Claude support chatbot leaves for production (Python)**

The excerpt below comes from the `main()` function of a test interface for a Claude support assistant named Eva. Streamlit is a Python framework, imported as `st`, and `ChatBot` is the application's own class, imported from its `chatbot` module.

```python
chatbot = ChatBot(st.session_state)

if user_msg := st.chat_input("Type your message here..."):
    st.chat_message("user").markdown(user_msg)

    with st.chat_message("assistant"):
        with st.spinner("Eva is thinking..."):
            response_placeholder = st.empty()
            full_response = chatbot.process_user_input(user_msg)
            response_placeholder.markdown(full_response)
```

**`chatbot.process_user_input(user_msg)`** is a Python call made from inside the Streamlit app. That arrangement works for an example, but deploying Claude for real-time support chat requires an API service.

**`st.chat_input` and `st.chat_message`** put the interface in the same program as the chat logic. Integration into a support workflow splits this into two tasks. First, an API wrapper is developed around the chatbot code. Second, a user-friendly web UI is built for interacting with the Claude-powered agent.

**`st.spinner` followed by `markdown(full_response)`** means the customer watches a spinner until the whole reply is ready. The deployed HTTP service could likewise return each reply whole, or it could use Server-Sent Events (SSE), which stream the response from server to client in real time and make the interaction feel smooth.

**`st.session_state`** is handed to `ChatBot` as the holder of the conversation. The deployed service should also retain context, so that a customer who leaves and returns can pick up the same conversation.